**Support reply: "Our Agent Skill is too big, so can we upload it in pieces?"**

*The question.* "Our custom Agent Skill for the Claude API has grown to 41 MB with new reference data, though it zips to 18 MB. We want to send half as one version and half as the next, renaming it `financial-skill-v2`. Our scripts will read from `/skills/skill_01AbCdEfGhIjKlMnOpQrStUv/`. Will that work?"

*The reply.* The plan runs into four rules.

The zip size doesn't count. The 30 MB limit is applied to all of the Skill's files together in their uncompressed form, so 41 MB is the figure that matters, and the bundle has to shrink.

Splitting across versions won't assemble a larger Skill. Versions are snapshots and not deltas. The second upload would hold only the second half, because omitted files are not carried over from the version before. After trimming, send the whole folder in one Python SDK call:

```python
import anthropic
from anthropic.lib import files_from_dir

client = anthropic.Anthropic()

new_version = client.skills.versions.create(
    skill_id="skill_01AbCdEfGhIjKlMnOpQrStUv",
    files=files_from_dir("financial_skill"),
)
```

The rename has to go. `SKILL.md`, the file at the top of the bundle, declares a `name` in its YAML frontmatter, and each new version must repeat the name that the Skill already has.

The path is also wrong. When a Messages API request lists a Skill in `container`, its files are copied into the code execution container at `/skills/{skill-name}/`. For your custom Skill that segment is the `SKILL.md` `name`, so a Skill named `financial-skill` lands in `/skills/financial-skill/`. Anthropic's pre-built Skills follow the same pattern with names such as `pptx`.